**Which inputs make the hybrid-search retriever raise an error**

Supplying zero indexes, passing query text that isn't a string, setting `k` to zero or below, or giving `k_rrf` a negative value each causes an error in the hybrid-search notebook of Claude Academy's "Claude with Amazon Bedrock" course. The indexes arrive through `def __init__(self, *indexes):`, and the other values arrive through `def search(self, query_text, k=1, k_rrf=60):`. These checks are part of the notebook version of the Python `Retriever` class, which merges vector search and BM25 results.